`/remember` is the slash command provided by the Remember plugin for Claude Code. Running it creates a concise handoff document that captures the current project state, the next steps and important context for the next session. A user can run it to save a handoff before ending a session:

```
/remember
```